**Q: New to the MCP Inspector. Does its server list need a special format, or can I write the JSON I know from other MCP clients?**

Write the JSON you know. A catalog (the Inspector's writable server list) or a config file (read-only) is an `mcpServers` object, with Inspector-specific settings placed inside each server's entry:

```json
{
  "mcpServers": {
    "my-stdio-server": {
      "command": "node",
      "args": ["build/index.js"],
      "env": { "API_KEY": "..." }
    },
    "my-modern-server": {
      "type": "http",
      "url": "https://api.example.com/mcp",
      "protocolEra": "modern",
      "modernLogLevel": "info",
      "headers": { "X-Tenant": "acme" },
      "roots": [{ "uri": "file:///Users/me/project", "name": "project" }]
    }
  }
}
```

The first entry is a stdio server started with a command. The second is an HTTP server, where settings such as `protocolEra` and `modernLogLevel` sit beside the `url`.